**Go developer here. Which field tells me an EFS customer is cleared to send requests?**

Read `Programs.Efs.Status` on the end customer's user profile. C# uses that same spelling, and elsewhere the field is `programs.efs.status`. For Enterprise Frontier Safeguards (EFS, beta) on Claude Models on Google Cloud (Google managed), it must be `active` before you send any request for that customer.

Retrieve the profile by its ID, which starts with `uprof_`. The Python version looks like this:

```python
client = anthropic.Anthropic()

profile = client.user_profiles.retrieve(profile_id)

print(profile.programs)
```

A status of `pending` means you check again later. A status of `rejected` means that end customer can't use EFS.